Typing "trigger a new code review on my current branch" or "list my open pull requests" into Claude Code is how a user drives one code review plugin from the claude.com marketplace. Its listing also offers "search for comments about error handling" and "show me the Greptile review for PR #42" as prompts to try, where PR means pull request. The prompts come after a setup step: configuring an API key for Greptile, the AI review agent behind the Greptile plugin.